**Q: Am I right that "Installation Information" in the GPL v3 can include authorization keys, not just instructions?**

Yes. The GNU GPL v3.0, which the anthropics/skills repository reproduces in THIRD_PARTY_NOTICES.md for FFmpeg 7.0.2, defines Installation Information for a User Product (a consumer product, or anything designed or sold for incorporation into a dwelling) as "any methods, procedures, authorization keys, or other information" required to install and execute modified versions of a covered work in that product from a modified version of its Corresponding Source. The definition also sets a standard of sufficiency: the information must ensure that the continued functioning of the modified object code is in no case prevented or interfered with solely because a modification has been made.